**Seeing what Claude Code found in a plugin and what failed**

Two questions come up while debugging a Claude Code plugin: which components were detected, and why something didn't load. Both answers are available in the session. For detected components, open the plugin's details on the **Installed** tab. For load failures and their causes, for instance a manifest entry naming a nonexistent path, read the **Errors** tab. These tabs belong to the `/plugin` command:

```
/plugin
```